**Printing only the answer**

Nadia runs a nightly Claude Agent SDK script whose output goes into a team report. It currently prints every message from the run, and she trims the log by hand each morning to find the conclusion.

Iterating over the messages from `query()` and checking for a `result` prints only the final result. In Python:

```python
async for message in query(prompt="Review the authentication module for security issues", options=options):
    if hasattr(message, "result"):
        print(message.result)
```

In TypeScript:

```typescript
for await (const message of query({ prompt: "Review the authentication module for security issues", options })) {
  if ("result" in message) console.log(message.result);
}
```

Here `options` is her existing configuration, which defines subagents, the separate agent instances that the main agent can spawn for focused subtasks. One caution applies: printing the result doesn't confirm that Claude delegated to a subagent rather than answering directly. To confirm that, Nadia has to detect the subagent invocation separately.